**The Zoom Plugin's SCIM2 endpoint inventory**

The Zoom Plugin is a Claude plugin for planning, building and debugging Zoom integrations. It sits in the `partner-built` folder of Anthropic's knowledge-work-plugins repository on GitHub. Among the reference files of its rest-api skill is `partner-built/zoom-plugin/skills/rest-api/references/scim2.md`, which serves as the plugin's authoritative endpoint inventory for the Zoom SCIM2 API.

This inventory mirrors the OpenAPI document that the official Zoom API Hub publishes for SCIM2, and every method and path in it is generated from that document's `paths` object. The file names the canonical OpenAPI JSON as https://developers.zoom.us/api-hub/scim2/methods/endpoints.json and gives `https://api.zoom.us` as the base URL for the API.

The surface that it describes is small. An endpoint operation is one HTTP method applied to one path, and the file counts 11 of them. They are spread over 4 path templates, meaning paths that may contain a placeholder in braces, and they are sorted under 2 tags. The Group tag holds 5 operations and the User tag holds 6. The four templates are:

- `/scim2/Groups`
- `/scim2/Groups/{groupId}`
- `/scim2/Users`
- `/scim2/Users/{userId}`

The file also states its own role. It is intended for endpoint discovery and inventory. The rest-api skill has a separate `examples/` directory, which is there for orchestration patterns, and the file says that those examples should not be treated as the canonical source of path names.